Anthropic offers Claude Mythos 5.1 as a gated counterpart to Claude Fable 5.1. Capabilities, specifications and prices are identical across the pair, so the Fable 5.1 figures carry over: a 1M-token context window, 128K max output, and $10 input / $50 output per million tokens. Use is limited to organizations verified through Anthropic's verification programs, of which the Cyber Verification Program is one. There are two ways to request access: apply to the program that covers the organization's use case, or contact its Anthropic, AWS or Google Cloud account team.